An update from a fitness app's ops script carried three values for Claude's Slack channel: on/off, a model and a long block of guidance. The guidance ran past 8,192 characters and was refused. The developer plans to resend only the shortened text, assuming that the other two went through.

They didn't. When the Claude Tag API (beta, Claude Enterprise organizations only) refuses any value in a request's `settings` object, it stores no setting from that request. The retry must include `enabled` and `model` along with the corrected `instructions`.

One part does persist. If the failed request set up the channel, as Set Up Slack Channel does, the channel stays set up even though none of the settings were stored. The script should therefore not treat such an error as proof that the channel is untouched.